A startup founder is drafting an investor slide. His designed proteins show fewer chemical weak spots than a long-marketed drug, and he wants to claim they will be easier to develop.

The binder-gauntlet back-tests page, in Anthropic's anthropics/life-sciences repository, gives reasons not to. It states that there is no validated computational developability rule set for de novo miniproteins. It adds that de novo designs look clean on liabilities and charge balance partly by construction; that is real, but it is not "more developable than anakinra", the marketed IL-1 receptor antagonist in its reference panel. Solubility, expression, aggregation, stability and protease resistance are measured properties, and computed descriptors can flag risks but cannot clear them.

What the founder can honestly say is that his designs sit inside, or where they sit outside, the computed ranges of small proteins that reached patients. Anything stronger needs laboratory measurements.